The siege skill of the math-proof plugin lets its judge come back to an earlier result. If the judge raised the goal to a more significant statement in an earlier round and that statement has not yielded, then from round MIN_ROUNDS on it may conclude on the goal already proved. It does this by re-stating that goal as the newest [GOAL] line in the claims ledger. For the last round the permission becomes an instruction: "In the final round, do that rather than letting the rounds simply run out."